anthropics/claude-plugins-official is the GitHub repository where Anthropic's Claude Code plugins are developed. Claude Code is Anthropic's agentic coding tool, and its own repository is anthropics/claude-code. The README in that repository links to claude-plugins-official, at https://github.com/anthropics/claude-plugins-official, as the place where the plugin development happens.